An account created through a Claude login isn't guaranteed to stay reachable that way. A user who once signed up with a Claude account can be among the people in Claude Enterprise organizations who are unable to sign in with Claude. An app that offers Sign in with Claude (beta) should therefore provide an alternative login for each account, including accounts that began with Claude.